**My Agent Skill tells Claude to write the same helper code on every run. Is there a better setup?**

*It works, and Claude is clearly able to produce the code, so bundling a file felt unnecessary.*

Write the helper once and ship it in the Skill as a utility script, meaning a pre-made executable file that the instructions refer to. Claude's ability to generate the code doesn't cancel the advantages of a ready-made version:

- **Consistency:** every use of the Skill goes through the same script.
- **Reliability:** a pre-made script is more dependable than generated code.
- **Time:** no code generation step is required.
- **Tokens:** the code doesn't need to be included in context.

After bundling it, replace the "write code that does this" instruction with one telling Claude to run the script.